`stop_reason` is the response field that drives a manual agentic loop on the Claude Messages API. Keep looping while it is `tool_use` or `pause_turn`. If you set `pause_after_compaction`, the value `compaction` also continues the loop. Tools run only at `tool_use`. For a request without `pause_after_compaction`, the two checks look like this in Python:

```python
keep_going = response.stop_reason in ("tool_use", "pause_turn")
run_tools = response.stop_reason == "tool_use"
```